An empty text block opening at index 2 is the last of four events in a sample Claude API stream where one model hands a response to another partway through:

```text
event: content_block_start
data: {"type":"content_block_start","index":2,"content_block":{"type":"text","text":""}}
```

Ahead of it, `content_block_stop` ends the block that was open at index 0, and then a `content_block_start` and `content_block_stop` pair at index 1 carries the `fallback` block. Together these events form a mid-stream handover in server-side fallback, the beta feature (header `server-side-fallback-2026-07-01`) that retries a refused request on a second model inside the same API call.